**I just started with Claude Code and my repo has a file full of API keys. How do I keep Claude away from it?**

Add a rule for that file to `permissions.deny` in your settings. This key is meant for files containing API keys, secrets or environment values. Once a path matches, Claude Code leaves it out of file discovery and search results, refuses reads of it, and stops the Edit and Write tools from touching it.

```json
{
  "permissions": {
    "deny": ["Read(./config/credentials.json)"]
  }
}
```

There is a gap to know about. A command that gets at the file another way, for example a script that opens it on its own, can still reach it unless the sandbox blocks that access.